**I named my server `db` in my plugin, but `/mcp` shows something longer. Did I break it?**

Nothing is broken. Claude Code gives every MCP server that a plugin declares a scoped name built from three parts: `plugin:<plugin>:<server>`. For a plugin called `my-plugin` whose `.mcp.json` declares a server called `db`, the `/mcp` command lists it as:

```text
plugin:my-plugin:db
```

Seeing that entry after you load the plugin is how you confirm Claude Code picked up the server. The scoped name also matters when you write an `mcp_tool` hook, the hook type that makes an MCP tool call at a point in Claude Code's lifecycle. Refer to the server there in the same form, `plugin:my-plugin:db`.